Bridging 45-minute pauses with `max_tokens: 0` keep-alive requests on a 5-minute prompt cache cost $0.71 USD per 5-issue triage session on Claude Fable 5.1 and $0.65 on Claude Fable 5.2, and those averages omit sessions in which keep-alive requests were lost. Leaving the 5-minute cache unrefreshed cost $1.68 and $1.43. Anthropic's lowest figures for pauses of that length, $0.59 on Claude Fable 5.1 and $0.53 on Claude Fable 5.2, came from the 1-hour prompt cache.